**Q: What order does the nextflow-development skill do things in?**

The `nextflow-development` skill in Anthropic's Bio-Research plugin (knowledge-work-plugins repository) follows a checklist of seven steps, numbered 0 to 6, for running nf-core pipelines:

```
- [ ] Step 0: Acquire data (if from GEO/SRA)
- [ ] Step 1: Environment check (MUST pass)
- [ ] Step 2: Select pipeline (confirm with user)
- [ ] Step 3: Run test profile (MUST pass)
- [ ] Step 4: Create samplesheet
- [ ] Step 5: Configure & run (confirm genome with user)
- [ ] Step 6: Verify outputs
```

Two steps are gates that must pass: the environment check and the test profile run. Two others call for the user's confirmation, namely the pipeline choice in Step 2 and the genome in Step 5. Step 0 is conditional and matters only when the data comes from GEO/SRA.